**Q: I'm new to this. I've been using `http://127.0.0.1:8400` for the self-hosted Claude Managed Agents quickstart stack in my terminal. Can I copy that same URL into the containers I launch for each session?**

That address won't do for a session container. `http://127.0.0.1:8400` works for a client or a local worker running directly on the quickstart machine, but it isn't an address that the container can reach.

`ANTHROPIC_BASE_URL` is the variable that holds your server's address. In each per-session container that runs `ant beta:worker run`, set it to an address that is reachable from inside that container. If the admin CLI printed `export ANTHROPIC_BASE_URL='http://127.0.0.1:8400'` when you created the environment, don't carry that value into the container unchanged.